# Handover note: one inventory tool, two deployments

Welcome to the warehouse assistant. Its only custom tool, a tool that we defined ourselves, looks up stock levels. You will find two handlers for it in the repository, and both are needed.

**Deployment A: Claude Platform on AWS, Managed Agents.** The tool is declared on the agent with `type` `"custom"`. Our handler listens for `agent.custom_tool_use` events, which is how a call from the agent arrives. For an allowed call, it runs the lookup and responds with a `user.custom_tool_result` event.

**Deployment B: Microsoft Foundry, Messages API.** Each request defines the tool in `tools`. Our handler reads `tool_use` blocks from Claude's response, runs the lookup and places the output in `tool_result` blocks of the following request.

People regularly ask whether deployment B can adopt the event handler. Custom tool availability by platform explains why it does not:

| Platform | Messages API | Managed Agents |
| --- | --- | --- |
| Claude API | All models | All models |
| Amazon Bedrock | All models | All models |
| Claude Platform on AWS | All models | All models |
| Claude Models on Google Cloud (Anthropic managed) | All models | All models |
| Amazon Bedrock (bedrock-runtime) | All models | Not listed |
| Claude Models on Google Cloud (Google managed) | All models | Not listed |
| Microsoft Foundry | All models | Not listed |

Read the platform names in full. Amazon Bedrock and Amazon Bedrock (bedrock-runtime) have different rows, as do the two Google Cloud offerings. If a third deployment comes up, its platform determines which handlers are candidates.